Thinking of helpers as things an agent can call, a developer at a genealogy service tries listing her census-reader and parish-record agents next to the lead agent's tools. A colleague suggests passing them in when each session starts. Neither spot is right.

In Claude Managed Agents (beta), that list of helpers is the roster of a multiagent session, and it lives in `multiagent`, a top-level field of the agent. It is not an entry in `tools[]` and it is not passed to `sessions.create()`.

She declares the roster on the lead agent, called the coordinator, and creates a session that references it. No delegation tool has to be written: the coordinator is given delegation tools automatically and decides when to use them. The SDK also sets the `managed-agents-2026-04-01` beta header itself on `client.beta.agents.*` and `client.beta.sessions.*` calls, and multiagent needs no additional header.